**Keeping one MCP connection open for many commands**

Running a long series of commands against a single Model Context Protocol (MCP) server does not have to mean connecting anew for each one. The `@modelcontextprotocol/inspector` package includes, besides the MCP Inspector itself, a client that makes the connection one time and holds it open while commands are issued. That client is named `mcpdo`. It shares the Inspector's core, and its status is experimental.